`client.beta.files.download` fetches the body of a file by ID, and in TypeScript it pairs with a session-scoped list to retrieve the outputs of a Claude Managed Agents (beta) session on a cloud sandbox after the turn completes. Each listed entry exposes `filename` and `size_bytes`. The list also contains the input files mounted on the session, so entries without `downloadable` are skipped. The `scope_id` filter needs `@anthropic-ai/sdk` >= 0.88.0.

```ts
for await (const f of client.beta.files.list({
  scope_id: session.id,
  betas: ["managed-agents-2026-04-01"],
})) {
  if (!f.downloadable) continue;
  console.log(f.filename, f.size_bytes);
  const resp = await client.beta.files.download(f.id);
  const text = await resp.text();
}
```